`{ type: "disabled" }` is rejected as a `thinking` value by Claude Opus 5.6, Claude Sonnet 5.6 and Claude Opus 5.5: the Claude API returns a 400 whatever the effort level. A thinking budget gets a 400 too. Thinking is always on for these three models, which leaves two equivalent choices in the Ruby SDK, namely omitting `thinking` or sending `{ type: "adaptive" }`.

```ruby
message = client.messages.create(
  model: :"claude-opus-5-6",
  max_tokens: 16000,
  messages: [{ role: "user", content: "Is 221 prime?" }]
)
```